**Q: My Claude Code mod's `/build-status` command shows its result as a transcript row. What should it do in a session where nothing draws rows? I don't want the command to look broken.**

Have the `command.run` hook reply with text instead. `$.ui.place` (Claude Code v2.1.314 or later) adds a row, a line in the terminal transcript, but it doesn't always show one, and the `isPlaced` field of its result tells you which case you're in:

```javascript
on('command.run', { command: 'build-status' }, async ($) => {
  const placed = await $.ui.place({ id: 'build-status' })
  return placed.isPlaced ? {} : { text: 'Build: passing' }
})
```

When the row is drawn, the hook returns an empty object, and your `ui.render` hook for the `Placed` component supplies the row's content. When nothing draws the row, the hook returns `Build: passing` as its text reply.